Aisha, a QA tester for a music-lesson app, has been told the storage connection is "done." She wants to know how Zoom checks the credentials and how she can confirm that recordings really arrive.

The app uses Bring Your Own Storage (BYOS), the Zoom Video SDK feature that saves cloud recordings directly to the customer's Amazon S3 bucket. According to the Zoom plugin for Claude, setup ends with two steps.

First comes verification: Zoom performs HTTP PUT, GET and LIST operations against the bucket to validate the credentials. Then comes the test, which is Aisha's part. She records a Video SDK session and checks that the recordings appear in the S3 bucket, under `Buckets/{bucketName}/cmr/byos/{YYYY}/{MM}/{DD}/{GUID}/cmr_byos/`.